Leaving out a needed hypothesis makes a claim false, and refuting that claim then casts doubt on an approach that was sound. To prevent this, `/math-proof:siege` from the math-proof plugin has its judge state all quantifiers, definitions and usable hypotheses along with the single claim still unproved. Extra restrictions, to some of the objects or to part of the parameter range, are allowed only when PROVED ledger entries already settle whatever lies outside them. A claim whose proof would leave admitted objects unsettled is a special case and does not qualify as the missing statement.